**What's the core idea behind AI Fluency for educators? I want to know what it's trying to do before I sign up.**

This Claude Academy course sets out to answer one question: how can I apply the AI Fluency Framework to my personal teaching practice? That framework consists of the 4Ds, namely Delegation, Description, Discernment, and Diligence. The course treats AI as a thinking partner for three kinds of work: enhancing course design, creating coherent learning materials, and developing authentic assessments. It also has your students in view, since participants learn to do this work while modeling responsible AI collaboration for the people they teach.